`client.Beta.Organization.ClaudeCode.ManagedSettings.RBACGroups` is the beta service in the Anthropic Go SDK (anthropic-sdk-go) for Claude Code managed settings that belong to an individual RBAC (role-based access control) group. It offers exactly four methods: `Get`, `List`, `Delete` and `Set`. The service defines neither `New` nor `Update`, so `Set` is the method that writes a group's settings.

```go
client.Beta.Organization.ClaudeCode.ManagedSettings.RBACGroups.Get(ctx, rbacGroupID, query)
client.Beta.Organization.ClaudeCode.ManagedSettings.RBACGroups.List(ctx, params)
client.Beta.Organization.ClaudeCode.ManagedSettings.RBACGroups.Delete(ctx, rbacGroupID, body)
client.Beta.Organization.ClaudeCode.ManagedSettings.RBACGroups.Set(ctx, rbacGroupID, params)
```